File expiry in the Claude Files API has a direct effect on message requests: a message that references an expired file fails. In the Anthropic Go SDK (1.65.0 or later, no beta header), the expiry is set at upload with `ExpiresInSeconds` and reported in `ExpiresAt`. After the file has expired, its `file_id` can no longer be used successfully in a message to Claude.